**Do Jira and Confluence need separate MCP servers?**

*We keep tickets in Jira and documentation in Confluence. I expected to hunt down one integration for each before Claude Code could use them.*

One server covers both. The mcp-atlassian server allows Claude to access Confluence and Jira. It is a Model Context Protocol (MCP) server, the kind of program that links Claude Code to an external service through Claude Code's built-in MCP client. You add it the same way as other servers:

```bash
claude mcp add [server-name] [command-to-start-server]
```

A typical use for Jira access in a development workflow is having Claude read ticket requirements, alongside other servers such as sentry-mcp for bugs logged in Sentry.